Payment trouble and a forbidden action are reported by the Claude API under adjacent but distinct status codes, and retrying fixes neither. When billing or payment is the issue, the response status is 402 and its error type string is `"billing_error"`. When the credential is not allowed to do what was requested, the status is 403 and the type string is `"permission_error"`.